**When `vault_credential.refresh_failed` fires, I'd like to log the OAuth token that failed. Where is it in the Managed Agents webhook body?**

It isn't there. Claude Managed Agents keeps webhook payloads thin on purpose: a delivery carries the event type and the IDs of the resources involved. Credential secrets, `stop_reason` and `outcome_evaluations` are among the things you should not expect in the body. Treat the webhook as a notice that something changed, then fetch the resource by ID for its current state. In Python, after `client.beta.webhooks.unwrap()` returns the verified `event`:

```python
data = event.data
match data.type:
    case "session.status_idled":
        session = client.beta.sessions.retrieve(data.session_id)
        notify_user(session)
    case "vault_credential.refresh_failed":
        alert_oncall(data.vault_credential_id)
```

Deletion events such as `session.deleted` are the exception. Nothing remains to fetch, so the event itself is final.